`pause_turn` and `tool_use` both appear in the `stop_reason` field of a Claude API response when generation has stopped but the work can go on. With `pause_turn`, seen in agentic flows, the model paused and can be resumed. With `tool_use`, Claude wants to call a tool, and the application executes that tool and continues. A TypeScript check for either case:

```typescript
const canContinue =
  response.stop_reason === "tool_use" || response.stop_reason === "pause_turn";
```